**Stripping thinking in the middle of a tool round**

An application that drops Claude's newest thinking, or all of it, needs one exception. If Claude's latest turn asked for a tool and you are now returning the `tool_result`, include that turn's thinking in the request. Claude loses any reasoning that is left out, and here it should complete the round with that reasoning in hand. On Claude API models with preserved thinking, the exception lasts while the tool call is open.